Stopping at the first healthy endpoint, choosing a file reader by file size, and printing only the last error lines of a log are all decisions that Claude's code can make between tool calls. They rely on programmatic tool calling on the Claude API, which needs the code execution tool at version `code_execution_20260120` or later and a supported model such as `claude-sonnet-5-6`. In the same order, these advanced patterns are called early termination, conditional tool selection and data filtering.